**`settings` array in Get effective organization settings**

`settings` is the field that holds an organization's enforced settings in the response to `GET /v1/compliance/organizations/{organization_id}/settings`, an endpoint of Anthropic's Compliance API. It is an array, and each object in it carries a `name`, a `value` and a `type`. Settings that the organization's administrators cannot change are omitted, with settings that report a compliance arrangement with Anthropic as the exception.

```json
"settings": [
  {
    "name": "access_transparency_enabled",
    "value": true,
    "type": "boolean"
  }
]
```